**Q: What does `ant beta:worker poll` actually do once it gets a job? Does it launch something else or do the work itself?**

By default it does the work itself. `ant beta:worker poll` claims work items from the queue of a `self_hosted` environment in Claude Managed Agents (beta) and runs each session in process. A work item represents a session for the worker to serve.

Adding `--on-work` with a script changes that. The poller still claims items from the queue, but it calls your script for each claimed item instead of running tools in process.

```bash
# Sessions run inside the poller
ant beta:worker poll

# The script is called for every claimed work item
ant beta:worker poll --on-work ./start-sandbox.sh
```

Both forms assume that `ANTHROPIC_ENVIRONMENT_ID` and `ANTHROPIC_ENVIRONMENT_KEY` are set on the host.